**We're on Claude Platform on AWS. Is updating an external key the same bearer-token call?**

*I was about to reuse the api.anthropic.com command with an API key. Does that carry over?*

On Claude Platform on AWS, the Update External Key request uses a regional AWS host and SigV4 signing with your AWS credentials, plus a session token header and an `anthropic-workspace-id` header:

```bash
curl https://aws-external-anthropic.$AWS_REGION.api.aws/v1/organizations/external_keys/$EXTERNAL_KEY_ID \
    -H 'Content-Type: application/json' \
    -H 'anthropic-version: 2026-10-21' \
    --aws-sigv4 "aws:amz:$AWS_REGION:aws-external-anthropic" \
    --user "$AWS_ACCESS_KEY_ID:$AWS_SECRET_ACCESS_KEY" \
    -H "x-amz-security-token: $AWS_SESSION_TOKEN" \
    -H "anthropic-workspace-id: $ANTHROPIC_AWS_WORKSPACE_ID" \
    -d '{}'
```

Put the fields to change in the JSON body; anything omitted stays as it is. The `geo` and `provider_config` fields lock once any workspace references the config.